**Calling List Message Batches with curl**

List Message Batches, an endpoint in the Claude API's beta reference, is reached at `https://api.anthropic.com/v1/messages/batches` with a GET request. The curl command below sets `anthropic-version` to `2026-10-21` and sends the key stored in `ANTHROPIC_API_KEY` as a bearer token in the `Authorization` header. It returns the Workspace's batches, newest first.

```bash
curl https://api.anthropic.com/v1/messages/batches \
    -H 'anthropic-version: 2026-10-21' \
    -H "Authorization: Bearer $ANTHROPIC_API_KEY"
```